A product manager reviewing a plan for internal Claude Code slash commands wonders whether every one of them should walk people through prompts, now that the team has seen how helpful a guided setup can be.

The interactive-commands reference of the command-development skill (plugin-dev plugin, anthropics/claude-plugins-official) closes by giving each approach a role: "With AskUserQuestion, commands become interactive wizards that guide users through complex decisions while maintaining the clarity that simple arguments provide for straightforward inputs."

AskUserQuestion is the tool that asks multiple-choice questions during a command, and arguments are values typed with the command. The reference suggests questions for complex options, multi-select scenarios and preference gathering. It suggests arguments for simple values such as file paths, numbers and names, and for scriptable workflows or fast invocations. The manager sorts each planned input into one group or the other.